**Changing one setting in an Employment Counsel profile**

An employment lawyer who needs to add a jurisdiction or swap an escalation contact in Anthropic's Employment Counsel plugin does not have to rerun the full cold-start setup interview or edit YAML by hand. Saying "update my profile", "add a jurisdiction", "edit my config", "change my [thing]" or "customize" matches the triggers of a skill built for single edits. That skill, found in the employment-legal plugin of anthropics/claude-for-legal, is `customize`. It runs as `/employment-legal:customize`, and its argument hint reads:

```
argument-hint: "[section name, or describe what you want to change]"
```